An organization owner hears from a data analyst who runs out of Claude allowance most weeks and has started rationing work until the reset.

In Claude for Government, the owner can move the analyst to a seat tier with a larger allowance. A seat tier is the allowance package an administrator assigns to a user. The move does not wipe the slate. Usage the analyst has already accumulated in the 5-hour and 7-day windows carries over, and what changes is the size of the allowance that usage is measured against.

There is a second option if the analyst is on a self-managed seat tier: the organization owner can also reset the analyst's usage limits.